**Q: Which Fusion connector command reads a model's parameters or its mass?**

There is none. The Claude for Manufacturing plugin's CAD adapter reference says the Fusion connector has no read command for parameters, regeneration health or physical properties, so each of those reads is a script run with `readOnly: true`. The parametric check reads `userParameters` and what drives each feature. Mass, volume and bounding box come from the body's `physicalProperties`.

The `readOnly: true` flag is enforced server-side, and the reference says to use it on every inspection call, such as listing bodies, reading parameters or reading a toolpath.